**Can the consulted model check the weather itself?**

A farm-management app gives its irrigation agent tools for reading soil sensors and fetching forecasts. The developer adds a stronger model for strategic input and expects it to pull a fresh forecast before it recommends anything, and to operate under the app's system prompt.

With the Claude advisor tool (beta, header `advisor-tool-2026-03-01`), it does neither. The advisor model, which the faster executor model consults mid-task, runs with no tools and no context management. The system prompt it runs under is supplied by Anthropic. It can still read the app's system prompt, along with the tool definitions and earlier tool results, because those arrive as part of the executor's quoted transcript. Seeing the forecast tool's definition does not let the advisor call it, so forecast data reaches the advisor through tool results already in the transcript.